A scorecard at a pet food company paints each Claude Enterprise control green for on and red for off. One subsidiary shows several red cells, and its administrators say they have no way to change those controls.

The scorecard reads the Compliance API's effective organization settings endpoint, `GET /v1/compliance/organizations/{org_uuid}/settings`, and fills in "off" for any name it can't find in `settings`. That default is the bug. The set of rows varies by organization. A row is omitted when the organization's administrators cannot change the setting, either because Anthropic policy controls it or because it isn't available to that organization.

The scorecard needs a third state. A present `boolean` row shows its `value`, and an absent row shows "not controllable by this organization's administrators." The code should also loop over the rows actually returned, without assuming a fixed list.